**I've been building on the API for a while, and I assumed the better time estimates in Opus 5.6 and Sonnet 5.6 came from me having to describe the model's speed in my own prompt. Is that how it works?**

No, the API supplies that information itself. As Anthropic described it in its claude.com changelog on December 21, 2026, the API adds a short note to the system prompt. That note tells Claude Opus 5.6 and Claude Sonnet 5.6 about how fast they write. According to Anthropic, knowing their writing speed brings these two models' estimates of how long their own work will take closer to the actual time.